**Memory files and agent output need their own persistence**

Suppose a self-hosted agent writes a report into its working directory and relies on a project `CLAUDE.md` memory file. If the container is replaced and the session resumes elsewhere, the transcript can come back while the report and the memory file are gone. Preserving them takes a mounted shared volume or a separate sync process. The reason is the narrow scope of the Claude Agent SDK's `SessionStore`, which mirrors only session transcripts.